Two features in a language-exchange app need opposite things from Claude. Suggesting a greeting should involve no deliberation at all, while untangling a learner's garbled paragraph needs careful work first. The developer has been writing separate prompts that plead for each behavior.

The Messages API's `thinking` field handles both directions. Thinking is the reasoning Claude does before it answers, and it is on by default. To switch it off, a Python request passes:

```python
thinking={"type": "disabled"},
```

Only a few models accept that value, and lowering effort is the better first step for cheap, routine requests. Where thinking is off by default, setting the field switches it on. This value is used with `claude-opus-5-6`:

```python
thinking={"type": "adaptive"},
```

Defaults and accepted values are set per model, so the developer confirms each value against the model that each feature calls.